Update Bundle is an operation that sets the instructions of a Claude Tag Bundle. The Anthropic Python SDK (anthropic-sdk-python) added it in version 2.9.0, released on 2026-11-16. Starting with that version, the Bundle object also returned its instructions. Support for creating and renaming Claude Tag Bundles came separately, in version 2.25.0 on 2026-12-22.